Consider a harness that rewrites its tool definitions or tidies up an old message before sending the next request to Claude Fable 5.2. Any thinking block that sits later in the history than the change is no longer valid, and editing the system prompt has the same result. Only adding new turns at the end avoids the problem, retains all thinking, and keeps cache hits high; compaction and context editing are the permitted departures from that rule. The mechanism behind this behavior is called preserved thinking.